One of two values goes missing on the `anthropic` Python SDK 1.x when code lists the same header under two casings and counts on both lines being sent. The SDK treats the spellings as one name and lets the later entry replace the earlier. To deliver both, write the name once and supply a single comma-joined value.

```python
# Was: {"X-Label": "nightly", "x-label": "batch"}
headers = {"X-Label": "nightly,batch"}
client.with_options(default_headers=headers)
```